**Choosing how to configure and authenticate the Anthropic Rust SDK client**

A client in the Anthropic Rust SDK (in beta) can be created in several ways. The right one depends on where the credentials come from and where the requests go.

*No settings in code.* Call `Client::from_env()?`. The result is ready for `client.messages().create(params).await?`.

*A setting chosen in code.* Start from `ClientBuilder::from_env()`, chain the settings, and finish with `build()`:

```rust
let client = ClientBuilder::from_env()
    .api_key("my-anthropic-api-key")
    .build()?;
```

*Requests that go to another address.* A gateway is a server that sits between the application and the Claude API. Add `.base_url("https://gateway.example.com")` to the same builder chain to direct the client to one.

*Your own access tokens.* A gateway behind a company's sign-in may expect tokens that you obtain yourself. For this case, give the builder's `credentials()` method an async function that fetches a token. No caching or renewal code is needed on your side: the client keeps the token, and it fetches a fresh one ahead of expiry or when a request comes back with a 401 response. The function hands its result back as an `anthropic::credentials::AccessToken`.

*An organization-scoped key.* One condition calls for an extra header. If the API key is a personal or service account key and its scope is the organization, put the workspace ID in the `anthropic-workspace-id` request header.

These options combine on one builder. A company gateway setup, for instance, can chain `.base_url(...)` and `.credentials(...)` together before calling `.build()?`.